**Q: Writing the stop-reason branch of my agent loop. Which values can appear while an advisor call is still pending?**

Two, and what decides between them is whether one of your own tools is waiting. This applies to Claude's advisor tool (beta) in the Messages API, where the executor model's call to a stronger advisor model appears as a `server_tool_use` block.

- **No client `tool_use` block awaits a result in that turn:** the response ends with `stop_reason: "pause_turn"`, and the `server_tool_use` block has no result. The advisor runs when you resume.
- **The executor also called one of your tools:** the response ends with `stop_reason: "tool_use"`. Send the `tool_result` blocks, and the pending advisor call runs at the start of that next request.

Handle both branches, since a pending advisor call doesn't always produce `pause_turn`.